Tomasz's team just started a new billing service, and Claude in their Slack channel can't work with its GitHub repository. He has been pasting files into threads by hand.

Tomasz is a Claude Tag channel manager for the channel, an Enterprise plan role that lets a non-Owner set up Claude there. The organization's bundles already grant the channel certain repositories, and he can add more beyond those. He opens the channel's Configure page through the **Configure** link in any Claude reply and uses the repository card on the **Tools and access** tab.

One limit applies: a channel manager can add only repositories their own GitHub account is an admin of. Tomasz is an admin of the billing repository, so it qualifies. A repository where his GitHub account isn't an admin is one he can't add.